Sign-In Data, such as a user's name and email address, carries obligations under Section 2 of Anthropic's Linked Identity Terms for apps that use Sign in with Claude (beta). You must maintain a privacy policy that covers this data, and present that policy along with your own terms before you create the user's account. You must also delete the data within 30 days after the user's account with you closes or at their request, unless law requires you to keep it.